SEP-2567 (created 2026-03-11) gives specific advice for unauthenticated Model Context Protocol (MCP) servers that issue state handles, the identifiers returned by a creation tool and passed to later calls. On such a server the handle is necessarily a bearer token, because there is no auth context to check it against. The proposal recommends generating it with at least 128 bits of cryptographically secure entropy and bounding its lifetime. Like the rest of its server guidance, this is non-normative.